**Background tests after file changes**

Running tests whenever files change, without holding Claude up, takes a script and a settings entry in Claude Code. The entry belongs in the project's `.claude/settings.json`, fires on `PostToolUse`, matches both the `Write` and `Edit` tools, and marks the command as async so it runs in the background:

```json
{"hooks": {"PostToolUse": [{"matcher": "Write|Edit", "hooks": [{"type": "command", "command": "${CLAUDE_PROJECT_DIR}/.claude/hooks/run-tests-async.sh", "args": [], "async": true}]}]}}
```

The script it points to needs `chmod +x` and lives at `.claude/hooks/run-tests-async.sh`.